**Cost codes missing from a project inventory**

A finance engineer at a consultancy wants a spreadsheet of claude.ai projects with the cost code attached to each. She pages through the project list, finds no cost codes in it, and starts copying them over by hand.

Cost codes of this kind are tags, available to eligible Claude Enterprise organizations. In the Compliance API, List projects doesn't return tags, but Get project details does, in a `tags` object that maps each tag's key to its current value:

```json
{"tags": {"cost_code": "CC-4410"}}
```

Her job should list the projects, then call Get project details for each one. The `tags` object is never `null`. It's `{}` in cases such as a deleted project or an organization that isn't eligible for tags. If the API can't read the tags, the request returns a 503 error, which the job should retry with backoff instead of recording the project as untagged.